A bootcamp student's video page sometimes breaks at startup because her code runs before Zoom's script has arrived. She uses `<script type="module">` with the CDN build of the Zoom Video SDK for Web.

The Zoom plugin identifies this as a race condition: the SDK may not be loaded yet. Its fix polls every 100 ms for the `WebVideoSDK` global and rejects with 'SDK failed to load' once the timeout, 10000 by default, passes.

```javascript
function waitForSDK(timeout = 10000) {
  return new Promise((resolve, reject) => {
    if (typeof WebVideoSDK !== 'undefined') {
      resolve();
      return;
    }
    const start = Date.now();
    const check = setInterval(() => {
      if (typeof WebVideoSDK !== 'undefined') {
        clearInterval(check);
        resolve();
      } else if (Date.now() - start > timeout) {
        clearInterval(check);
        reject(new Error('SDK failed to load'));
      }
    }, 100);
  });
}

await waitForSDK();
const ZoomVideo = WebVideoSDK.default;
const client = ZoomVideo.createClient();
```

She awaits it before calling `createClient()`.